**Code review: a new tool category for agent-sdk-workshop**

A contributor to anthropics/agent-sdk-workshop, the workshop repo for the Python Claude Agent SDK, opened a pull request that adds a tool category, a group of pre-built tools that attendees can pick for their agent. The reviewer left four comments.

**Structure: one step is missing.** A tool category is added by editing `02-breakouts/_shared/tool_library.py` in three steps: define `@tool`-decorated async functions, bundle them with `create_sdk_mcp_server`, and add them to the `TOOL_CATALOG` dict at the bottom of the file. The functions are in the right file, and the bundling follows the repo's pattern:

```python
my_server = create_sdk_mcp_server(name="...", tools=[...])
```

The diff never touches `TOOL_CATALOG`, though. Please add the entry.

**Third-party key: remove it.** One tool calls a live ticketing service with its own credential. The repo needs no external API keys beyond `ANTHROPIC_API_KEY`, and every tool is backed by static JSON. Replace the call with mock data.

**Missing file: do not crash.** The lookup tool raises an error when its JSON file is absent. Data files are optional for every tool category, so a missing file should return empty results gracefully.

**Stray files: drop them from the commit.** The branch force-adds `memory_store.json` and a `__pycache__/` directory. The `.gitignore` covers both of these, along with `.env`, the file that holds the pasted API key. None of the three belongs in the diff.